**"Always allow" in Claude Desktop on third-party (3P)**

"Always allow" is a choice that lets Claude act in other apps without asking; connectors are what let Claude work in those apps. Since the week of December 7–11, 2026, admins can stop people from selecting "Always allow" for actions that could change something, in chats and in Cowork. The control is for organizations using Claude Desktop on third-party (3P), where Claude runs through a provider the organization chooses, like Amazon Bedrock.